# Memo: reporting thinking usage for our Claude API stock agent

**To:** Agent team
**Subject:** One usage line per question

Our Python agent uses adaptive thinking with a lookup tool, so a single question can trigger several requests. A per-request log hides the total for the question. Please report usage per turn, meaning all requests made to answer one question.

**Method.** Start both counters at zero when a question arrives, and add to them after every response. In the snippet, `send()` is our wrapper around `client.messages.create`.

```python
output = thinking = 0
while True:
    response = send()
    output += response.usage.output_tokens
    if details := response.usage.output_tokens_details:
        thinking += details.thinking_tokens
    messages.append({"role": "assistant", "content": response.content})
    if response.stop_reason != "tool_use":
        break
    # ...append the tool results as one user message
print(f"Turn: {output} output tokens, {thinking} for thinking")
```

The `if` matters, since `thinking_tokens` should be read only when `output_tokens_details` is present.

**Reference figures.** One run of Anthropic's inventory example on Claude Opus 5.5 gave these counts:

| Question | Output tokens | Thinking portion |
|---|---|---|
| "Will product MUG-7 sell out before a reorder lands?" | 595 | 99 |
| "How about MUG-9? Can both share one order?" | 733 | 148 |

They come from a single run on that model, so treat them as a sample of the format. Both questions went through the same function and one shared `messages` list. Only the counters reset between them, while the history, earlier thinking included, carried over.

**If the thinking share looks too high or too low.** Effort is the setting that controls how much Claude thinks. Change it, ask the same questions again, and put the new per-turn output and thinking counts beside the old ones.